**Q: We're adding AWS and Google Cloud alongside our direct Anthropic integration. Do the version and beta headers for retrieving a Claude environment change per platform?**

In Anthropic's examples for the Claude API's beta Get Environment endpoint, they don't. The three examples, covering the direct Anthropic API, Claude Platform on AWS, and Google Cloud (Anthropic managed), all send the same pair:

```bash
-H 'anthropic-version: 2026-10-21' \
-H 'anthropic-beta: managed-agents-2026-04-01'
```

What differs between them is the URL and the authentication. The direct call goes to `api.anthropic.com` with an API key as bearer token. The AWS call goes to `aws-external-anthropic.$AWS_REGION.api.aws` with SigV4 signing. The Google Cloud call goes to `claude.googleapis.com` with a bearer token from `gcloud`.